**The `[1m]` suffix on a custom model ID in Claude Code**

Appending `[1m]` to an unrecognized custom or gateway model ID tells Claude Code that the model has a 1M context window. Add the suffix wherever you set the model, for example on the command line in your shell:

```bash
claude --model 'my-gateway-opus[1m]'
```

Claude Code auto-compacts to fit the window it assumes for an ID, so the suffix corrects a wrong assumption for a 1M model. One exception applies: if you turned off 1M context, the ID gets the same window whether or not the suffix is present.